Heavy traffic on other Admin API endpoints can get a member sign-out throttled, because a Claude Enterprise organization's sign-out calls draw on the limit that those endpoints share. No dedicated sign-out limit exists. Once the organization is over the shared limit, the beta request `POST /v1/organizations/users/{user_id}/sign_out` comes back with status 429, and the time to retry is given in the response's `retry-after` header.